Thinking titles, the beta status lines that the Claude Messages API streams during reasoning, are not eligible for HIPAA readiness. This applies to `/v1/messages` with `display: "titles"`. If a HIPAA-enabled organization sends the `thinking-display-titles-2026-12-01` beta header, the request returns a 400 error. Such an organization should leave the header out and pick a thinking display value other than `"titles"`.